A `compaction` block carries a summary that should not be displayed to end users. The Claude Messages API creates the block during threshold compaction, its beta feature (`compact_20260112` edit) for replacing older context with a summary. On Claude Opus 5.6 and Claude Sonnet 5.6, the default summarization prompt tells Claude to leave out values that the system prompt or system messages say not to reveal. That direction is no guarantee, and the summary can still include confidential values.